**Which business uses did Anthropic suggest for Claude's Research combined with Google Workspace?**

Anthropic's April 15, 2025 announcement named three kinds of work teams. Marketing teams can have Claude gather competitive intelligence from the web and pull in product specs, positioning and strategy documents to create launch plans. Sales teams can get detailed briefing documents for client meetings, built from correspondence history, calendar invitations with meeting notes, and the latest updates about the prospect's company. Engineers can have Claude analyze design documents and system specifications alongside external API documentation, implementation patterns and security best practices, to create technical solutions that integrate with existing systems.